**Q: I'm making an inventory of what our key encrypts on Claude Enterprise, and I have two items left: plugins published through the Plugins API, and Security posture attestations. Are they fully covered?**

The two get different treatment. For plugin versions in the Plugins API, a customer-managed encryption key (CMEK) on Claude Enterprise encrypts each version's display name, description, version number, release notes and files. It also encrypts the version's list of components, such as its skills and commands.

Security posture attestations are only partly covered. Your key encrypts the comments on an attestation, but not the rest of it. In your inventory, list attestation comments as encrypted with your key and the remaining attestation content as outside it.